Agency guidance and policy manuals are often more current than regulations, according to Anthropic's legal-clinic plugin, whose research roadmap lists them next to agency regulations found in the CFR. An immigration question also brings in BIA precedent decisions and the USCIS Policy Manual. This group of regulatory and administrative leads is included only if applicable, especially for immigration, and it is one part of the roadmap built by the plugin's `research-start` skill.